**Q: How much space do Level 3 and 4 competitors, pipeline programs and withdrawn drugs each get in an asset-comps competitive map?**

The synthesis phase of asset-comps, in anthropics/life-sciences, sets this by competitor level and status. A Level 3 or 4 competitor gets one 1-2 sentence bullet if marketed, or one Pipeline table row if in development. A Level 1 or 2 pipeline program gets a paragraph, 2-3 sentences if late-stage and 1-2 if early-stage, or its group's paragraph if it sits in a group row of the Main rivals table. It also gets a Pipeline row. Withdrawn programs at any level have no paragraph, only a row in the Withdrawn/Failed table stating what happened, why, and the lessons for the drug being mapped.